Pausing a rule without deleting it can be done in two ways in hookify, the plugin from Anthropic's claude-plugins-official repository that creates hooks from markdown rule files. One is interactive: running `/hookify:configure` opens an interface for toggling rules. The other is a manual edit of the rule's `.local.md` file, changing the frontmatter line to:

```yaml
enabled: false
```

Changing the same line back to `enabled: true` turns the rule on again.